Sensitivity tables for IRR (internal rate of return) and MOIC (multiple on invested capital) have a dedicated slash command in Claude for Financial Services, the Anthropic repository published on GitHub as anthropics/financial-services. The command belongs to the repository's private-equity vertical plugin and prompts for its input with this argument hint:

```
argument-hint: "[company or deal parameters]"
```

Its one-line description reads "Build IRR/MOIC sensitivity tables". The plugin keeps the definition in `commands/returns.md`, and the command is called `/returns`. The repository's README says that its outputs are drafts staged for review by a qualified professional and do not constitute investment advice.